**I've always hoisted system messages into the top-level `system` field when normalizing requests for Claude. Is that still right?**

No, leave a `role: "system"` message at its position in `messages`. On Claude models that accept system messages, callers add them mid-conversation on purpose, so that the top-level system prompt stays the same on every request:

```json
{
  "role": "system",
  "content": "Plan mode is off. You can edit files."
}
```

On Claude API models with preserved thinking, moving such a message into `system` makes the thinking already in the conversation invalid. The request then fails the prefix check, which catches changes to earlier content, and can get a 400 error. Take the hoisting step out of your library, proxy, or gateway.